A platform engineer designing an agent notices that it would send much of the same background material to the model over and over. She wants to know how much of that repeated material a company running at production scale managed to reuse.

CircleCI, which built its autonomous CI/CD maintenance agent Chunk with Claude, reported a figure for this. According to the CircleCI case study on claude.com, the company achieved 90%+ prompt cache efficiency in production with Claude. The case study explained what the number means: context was reused rather than reprocessed across workflows. For the engineer, the relevant details are that the figure came from production use and that it is stated as 90% or more.